A developer at a small translation agency keeps a text file of lessons that his Claude agent has discovered, such as which client prefers formal address. He pastes the file into every new conversation by hand and updates it himself when he remembers to.

Claude's memory tool replaces that routine. Its tool type identifier is `memory_20250818`, and it enables cross-conversation learning: Claude writes down what it learns so that it can use the information in the future. It works like a notebook in which Claude takes notes and which it refers back to, as a person would. With the tool enabled in his API calls to a supported model such as Claude Sonnet 4.6 (`claude-sonnet-4-6`), Claude does the note-taking, and his application executes the memory operations, because the tool is implemented client-side.